While recording tutorial videos, Beatriz found that Claude Code printed a line after a turn saying how long it had taken, something like "Cooked for 1m 6s". She wanted a cleaner screen for her viewers. She also wished she could add a remark when approving an action, not just approve it.

Claude Code 2.1.7 covered both points. It added the `showTurnDuration` setting, which can hide turn duration messages such as "Cooked for 1m 6s". That is the setting Beatriz needed for her recordings. The same release added the ability to provide feedback when accepting permission prompts, the requests in which Claude Code asks for the user's permission. From 2.1.7, she could accept such a prompt and give feedback along with the acceptance.